A legal operations manager has been asked whether a peer-knowledge add-on for Claude has enough material behind it to be worth her team's time. She needs figures for a short memo.

For Lloyd, The L Suite's plugin in the Claude marketplace, the figures come from The L Suite itself, and her memo should attribute them that way. The L Suite says the knowledge available through Lloyd includes 2,000+ annual discussion threads, 300+ playbooks, 3,000 shared documents/artifacts, and 2,000+ hours of video content. It also counts 10,000 pieces of feedback on outside counsel and vendors, which The L Suite calls unbiased. The thread figure is an annual one. The memo should also record who can reach this material: Lloyd is for members of The L Suite only.